**New message or existing one? Look at what ends the history**

The last entry in `messages` settles the question for an async tool loop on the Claude Messages API. When a response from Claude comes after the previous results, the next results get their own new `user` message. When the previous results are still the final entry, nothing new is appended. A running result for a test call, for example, is overwritten there by that call's final result. This second path is the merge: same `user` message, with the newer result for a call replacing the older.